When Cowork's workspace disk ran low, Claude Desktop began on 2026-06-09, in version v1.11847.5, to clear out caches and old temporary files automatically. People who wanted to reclaim Cowork's disk space themselves got a menu item in the same version. It was placed under Help > Troubleshooting and labeled "Free Up Cowork Disk Space".